What can a Go program still learn from a code execution run whose result came back encrypted? It can read the return code and the error stream, through the same field names that `BashCodeExecutionToolResultBlock` uses. Standard output is the part it cannot read. This applies to `CodeExecutionToolResultBlock` in the Anthropic Go SDK, where `Content.Stderr` and `Content.ReturnCode` remain and `Content.Stdout` is included only for unencrypted results.

```go
if b.Content.Type == "encrypted_code_execution_result" {
    fmt.Println(b.Content.ReturnCode, b.Content.Stderr) // no readable stdout
}
```